**Configuration keys that block desktop extension migration to Claude Enterprise**

`isDesktopExtensionEnabled`, `isDesktopExtensionSignatureRequired`, and `developerModeEnabled` are keys in the Claude Enterprise configuration, and each can stop all desktop extensions from migrating when Claude Desktop moves off a cloud provider. The blocking values are:

* `isDesktopExtensionEnabled` set to `false`
* `isDesktopExtensionSignatureRequired` set to `true`
* `developerModeEnabled` set to `false`

Any one of these is enough. No desktop extensions migrate either when desktop extensions are off for the organization.